**`pid`, `status`, `sessionId` and `name` in `claude agents --json`**

These four fields in Claude Code's JSON session list are conditional. `pid` is the process ID and `status` is `busy`, `waiting` or `idle`; both are present only while the session's process is alive. `sessionId` is the full session UUID, which works with `claude --resume`, and it appears when set. `name` also appears when set. An interactive session that you never named gets a `name` assigned by Claude Code.

```bash
claude agents --json
```

The command is part of agent view, a research preview feature.